A security reviewer is evaluating an agent that reads contracts. Much of that text was written by outside parties, so she asks which part of the system sees it and what that part is able to do.

In the Renewal Watcher template from Anthropic's anthropics/claude-for-legal repository, contract text, counterparty messages and comments in the CLM (the contract management system) are all treated as untrusted input, and the design uses three-tier isolation. Only one worker, `repo-reader`, touches untrusted documents. Its tools are `Read` and `Grep` only. Its connectors are ironclad and gdrive, both read-only, with imanage off by default. What it passes on is length-capped, schema-validated JSON. The other two tiers, `deadline-calculator` / orchestrator and `alert-writer`, do not touch untrusted documents and have no connectors, so the worker exposed to outside text is never the one that can write files.